An insurance claims tool calls Claude Sonnet 5.6 through Amazon Bedrock's bedrock-runtime, and its developer wants adjusters to see what the agent is doing between lookups. The prototype did this on the Claude API, and the question is whether it carries over.

It does. Progress updates, the short notes Claude writes between tool calls, are in beta on the Claude API, Amazon Bedrock, Claude Platform on AWS, Claude Models on Google Cloud (both Anthropic managed and Google managed) and Microsoft Foundry. The beta is named `thinking-display-updates-2026-08-18`.

On bedrock-runtime, that value goes in the `anthropic_beta` array of the request body:

```json
{
  "anthropic_beta": ["thinking-display-updates-2026-08-18"]
}
```

The same request sets thinking `display: "updates"`. If the beta is missing, `"updates"` gets a 400 `invalid_request_error`.